A data analyst asks his agent to look around its sandbox, and the first command, `ls /`, fails. He had expected restrictions on writing, not on looking.

His session is running in the NVIDIA OpenShell demo for Claude Managed Agents in anthropics/claude-quickstarts, where `policy.yaml` sets what each session's sandbox may touch. The `filesystem_policy` part of that file lists the paths a process in the sandbox can open. A path missing from the list cannot be read either, and that is why `ls /` fails in the demo.

If the agent needs another directory, he has to add the path under `filesystem_policy` and then get a new sandbox. OpenShell fixes the file rules once a sandbox has started, so the sandbox he is using keeps the rules it began with.